**`/my-skill` and description matching in Claude Code**

Typing `/my-skill` in Claude Code runs a custom skill named `my-skill` directly. That is one of two ways to test a skill there. The other is to describe a task that the skill's `description` covers and check that Claude uses the skill. The `description` is the frontmatter field in `SKILL.md` that Claude reads to decide when to load a skill, so revise it if Claude doesn't pick the skill up on its own.